**One helper function of mine has to serve both streamed and non-streamed Claude calls. Is the reason for stopping in the same spot?**

It sits in two different places, so the helper needs two paths. A non-streaming Claude Messages API response has `stop_reason` as a top-level field, and that is the value a tool-use loop reads. With the reply saved in `$response`, `jq` extracts it:

```bash
stop_reason=$(echo "$response" | jq -r '.stop_reason')
```

When the request sets `"stream": true`, the reply is a series of Server-Sent Events, and the value is nested as `delta.stop_reason` in the `message_delta` event. Here it is `"end_turn"`:

```
event: message_delta
data: {"type":"message_delta","delta":{"stop_reason":"end_turn"},"usage":{"output_tokens":12}}
```